Someone who wants to delegate a task that involves signing in to a website, while not sharing the password, can connect their password manager to Claude Duet. The Claude marketplace entry that makes this connection is the 1Password connector. Its availability is limited at present, since Claude Duet is the only place it can be used for now.